Amazon EMR, Amazon SageMaker Catalog, Amazon MWAA, Amazon Managed Service for Apache Flink, Amazon MSK, Amazon OpenSearch Service, Amazon Redshift, Athena, AWS Glue, and S3 Tables all appear in the description of a single plugin in the Claude marketplace. The listing says these services are used for orchestration, ETL (extract, transform, load), streaming, search, analytics, and data lake workflows. The plugin described this way is AWS Data Analytics.